At a fintech startup, product managers use Claude Desktop while developers work with Claude Code in the terminal, and both groups log in to the same LLM gateway. Aisha, who owns the identity provider, has registered one application with one return address and asks whether that covers both groups.

The answer depends on how the Claude Desktop gateway single sign-on configuration is managed. A second redirect URI is needed on the identity provider application when two conditions hold together: the configuration is managed from the Enterprise Admin Console, and developers also sign in to the gateway from Claude Code in the terminal.

Aisha's company meets both, so she keeps the first redirect URI, which in Microsoft Entra ID is `http://127.0.0.1/callback`, and adds a second one for Claude Code. With Okta, the second redirect URI uses the same fixed port as the first.